A telehealth scheduling vendor is in the middle of an incident on its Claude Enterprise MCP tunnel. The engineer has two installs to deal with and starts writing a careful script to gather, compress and upload every log before touching anything else.

The compromise response allows far less time: 1 minute at most for saving logs. The first install's logs go to `~/tunnel-logs.txt`. Every additional install or project gets a file name of its own, so the vendor's second install needs a second name.

These files can hold sensitive data, and each one should be copied to a safe system. The copy must not hold up the next step, which is stopping the tunnel stack as soon as the Owner has archived the tunnel. Any log file still uncopied at that point gets copied once the stack has been stopped.